**What `tunnel-client` runs and mounts**

`tunnel-client` runs the image named in `TUNNEL_CLIENT_IMAGE` with the `connect` command in a Docker Compose deployment of a Claude Enterprise MCP tunnel. It receives the tunnel's ID through the environment, and its config file and connect token arrive as read-only bind mounts.

```yaml
    image: ${TUNNEL_CLIENT_IMAGE:?}
    command: ["connect", "--config=/etc/tunnel-client/config.yaml"]
    environment:
      TUNNEL_ID: ${TUNNEL_ID:?}
    volumes:
      - {type: bind, source: ./config/tunnel-client.yaml, target: /etc/tunnel-client/config.yaml, read_only: true, bind: {create_host_path: false}}
      - {type: bind, source: ./data/connect-token, target: /etc/tunnel-client/connect-token, read_only: true, bind: {create_host_path: false}}
```